On the technology team at PayPal, the digital payments company, one of the AI tools that saw the most use came from Anthropic. The case study "Scaling AI for over 12K employees" identified it as Claude Code and placed it among the most-used AI tools for that team.